# How to start a marketplace file for Claude Code

A Claude Code plugin marketplace begins with `marketplace.json`, which names the marketplace, identifies its owner, and carries one entry per plugin. These steps produce a first version of the file.

1. **Create the file in the right folder.** Inside your marketplace's directory, make a `.claude-plugin/` folder and save the file as `.claude-plugin/marketplace.json`.

2. **Fill in the required keys.** The keys `name`, `owner`, and `plugins` are required, and `owner` needs its own `name`.

```json
{
  "name": "harbor-tools",
  "owner": { "name": "Harbor Platform Team" },
  "description": "Plugins for the Harbor team",
  "plugins": []
}
```

3. **Pick a distinctive name.** Claude Code lets each user register one marketplace per `name`. Someone who already has a `harbor-tools` marketplace registered can't hold a second one with that name at the same time.

4. **Add plugin entries.** Each object in `plugins` needs a `name` and a `source`, which says where to fetch the plugin. When a source is relative, count from the marketplace root, meaning the directory that contains `.claude-plugin/`. Do not count from `.claude-plugin/` itself.

5. **Validate the result.**

```
claude plugin validate <path>
```

The last step catches mistakes that loading does not. When Claude Code meets a key that it doesn't recognize, at the top level or inside a plugin entry, it skips the key and raises no error. A misspelled key therefore loads silently. The validator lists every unknown key as a warning, so read the warnings and correct any key that was meant to be a real field.